One-time setup on a new machine became a single QuickDesign CLI command, `quickdesign init`, which combines a doctor check, the bundled skill and login. That bootstrap shipped alongside auto-subtitle and karaoke support in `video subtitle`, refresh-token handling, and a Chrome PNA fix for browser OAuth with a terminal-paste fallback running in parallel. According to the project's README roadmap, these additions make up @quickdesign/cli v0.3, which is marked done.